**Updating a Managed Agents agent: must I send `version`?**

*I remember it being mandatory. And what's the 409 about?*

It became optional on July 22, 2026. When you update a Claude Managed Agents agent, you choose between two behaviors. Including `version` gives you optimistic concurrency: the update is checked against the version you supply, and a mismatch comes back as a 409 error. Leaving `version` out applies the update unconditionally, with no such check. Send it when several people or processes might edit the same agent and you want a conflicting change to be detected. Omit it when your update should go through whatever the agent's current version is.